Ahmed writes an investing newsletter and is trying the Research Desk, Anthropic's workshop sample for Claude Managed Agents in anthropics/cwc-workshops. He wants to know what the weekly report should contain, and what it should look like in a week when none of his companies has filed anything new.

The prompt `research-desk/prompts/memo_task.md` lists three topics for the memo. The first is which companies filed since the last memo and what changed. The second is the two or three themes moving across the watchlist. The third is which existing desk notes are now stale and should be refreshed next, which points to the desk's upcoming work.

Quiet weeks have their own rule. If nothing on the watchlist has filed since the desk's notes were written, the agent is told to "say so in the memo and keep it short." The prompt still calls for a memo in that case, just a brief one.